Some users cannot yet say what their interview process for a new hire will be. Role level and company size then become the basis for a sensible default that Claude proposes, and the work moves forward only after the user has confirmed it. This fallback is written into the role intake of the job-post-builder skill, which belongs to the Small Business plugin from Anthropic.